An editor at a cookbook publisher keeps reorganizing folders of stored notes, and Hana, the developer who maintains their Terraform configuration, worries that her reference to one style note will break each time it moves.

She should point at the note by its ID. In the Anthropic Terraform provider's `anthropic_beta_memory` data source (public beta), a memory is a text document at a path inside a memory store, and its ID (`mem_...`) stays the same when the path changes. Retrieving, updating or deleting a memory is done by passing that ID. The optional `memory_id` argument takes the ID of the memory to retrieve, and the read-only `id` attribute holds it as well.

```hcl
data "anthropic_beta_memory" "style_note" {
  memory_store_id = "memstore_..."
  memory_id       = "mem_..."
}
```

If the editor moves the note to another folder, Hana's block still finds it.